**Migration memo: what async tools and workflow runs change for our client**

Our Python client for Claude Managed Agents (beta) was built around `session.status_idle`, the event that says the agent has stopped and awaits input. We are adding async tools and workflow runs, and three habits need revisiting.

**Approvals today.** We allow everything pending once the session idles:

```python
with client.beta.sessions.events.stream(session.id) as stream:
    for event in stream:
        if event.type == "session.status_idle" and (stop_reason := event.stop_reason):
            match stop_reason.type:
                case "requires_action":
                    for event_id in stop_reason.event_ids:
                        client.beta.sessions.events.send(
                            session.id,
                            events=[{
                                "type": "user.tool_confirmation",
                                "tool_use_id": event_id,
                                "result": "allow",
                            }],
                        )
                case "end_turn":
                    break
```

This pattern has been acceptable because our sessions meet both of its conditions: no custom tools and no self-hosted sandbox.

**Approvals after the change.** With a workflow run open or async tools in the session, a call can be waiting for confirmation while the status still reads `running`. The trigger therefore moves from the idle event to the call itself. Whenever an `agent.tool_use`, `agent.mcp_tool_use`, or `agent.custom_tool_use` event arrives with `evaluated_permission` equal to `ask`, we answer it then.

**Detecting the end of an interrupted turn.** Once the agent applies a `user.interrupt`, that event shows up on the stream and the turn closes with `session.status_idle`. Its `stop_reason.type` is `end_turn`, which a naturally completed turn also reports. Open workflow runs survive the interrupt, and one that is running can keep the session `running`. Our cancel path cannot assume the idle event will come.

**The reach of an interrupt.** With async tools, tool calls are issued from scripts that the agent writes. An interrupt ends the unfinished scripts on each thread it reaches and closes the calls they made. Scripts and workflow runs thus react differently to the same event.